**What a local session record corresponds to**

A local session, in the Compliance API for Claude Enterprise organizations, is the record of one client session ID from a product running on a user's machine, such as Claude Code or Cowork in Claude Desktop. Two user actions begin a new record: opening a new conversation in the client and clearing the context. Each record has an `id`, for example `clls_01HxKpLmNoPqRsTuVwXyZaBc`. Treat that value as an opaque string, since its format might change without notice.